`/export` in the Claude Code CLI opens a menu with two choices for the current conversation: copy it to your clipboard, or save it as a plain-text file. Passing a filename after the command skips the menu and writes straight to that file. On Claude Code v2.1.327 or later, the file you name can't already exist.